**`MODE_ENTER`, `MODE_REFRESH` and `MODE_EXIT`**

`MODE_ENTER`, `MODE_REFRESH` and `MODE_EXIT` are the texts that `ModeAgent` sends as mid-conversation system messages (on models and platforms that support them) in the Claude API orchestration-mode example, written with the Anthropic Python SDK for `claude-opus-5-6`. `MODE_ENTER` is the full mode text, sent on entry. `MODE_REFRESH` is a one-line reminder sent every `TURNS_BETWEEN_REFRESHERS` user turns. `MODE_EXIT` announces that the mode is off. Sending either of the first two resets the turn counter.

```python
if self._exit_pending:
    self._exit_pending = False
    self._mode_announced = False
    due.append({"role": "system", "content": MODE_EXIT})
if self.mode_on:
    if not self._mode_announced:
        self._mode_announced = True
        self._turns_since_reminder = 0
        due.append({"role": "system", "content": MODE_ENTER})
    elif self._turns_since_reminder >= TURNS_BETWEEN_REFRESHERS:
        self._turns_since_reminder = 0
        due.append({"role": "system", "content": MODE_REFRESH})
```